"Write something for the newsletter," types a volunteer at a community garden, and the AI returns a generic paragraph about the joys of nature. She had wanted a short notice asking members to help repair the shed on Saturday, but none of that reached the AI. The gap she has run into is covered by Description, one of the four competencies (the 4Ds) of the AI Fluency Framework from the Claude Academy course "AI Fluency: Framework and Foundations". Description is the competency of communicating effectively with AI: clear communication that bridges a person's intentions and the AI's capabilities. Applying it, she puts her intention into words, saying who will read the notice, what it should ask of them, and how long it should be.